An engineer who doubts a diagnosis posted by the oncall-kit's Claude agent has specific places to look. The "would change my mind" line names what to check, and each claim links to its supporting query, panel or diff. Unlinked claims are marked as hypotheses and deserve only that weight. The advice to open one evidence link before taking action, along with the statement that the confidence level is honest, comes from the `ONBOARD.md` guide in anthropics/oncall-kit.